**Q: "Adaptive" should mean easy questions get instant replies, right? On Claude Fable 5.2 at `high` effort, I see reasoning on nearly everything.**

Adaptive thinking lets Claude judge how much reasoning a request needs, and it can answer an easy query directly, but how often it does so depends on the model. At `high` effort and above, Claude Fable 5.2 and Claude Mythos 5.2 think before almost every reply, so what you're seeing is expected.

On Claude Fable 5.2, cut thinking by lowering the effort level rather than by adding a prompt. In Anthropic's testing, an instruction to answer directly without deliberating didn't stop Claude Fable 5.2 from thinking at `medium` effort and above.